**What changes in meetings with a client's marketing chief once Claude agents do the analysis? Has anyone at JAKALA described it?**

Amedeo Guffanti, Global Managing Director of JAKALA's Activation Business Line, described the change in Anthropic's case study on the Milan data and AI company. He said the conversation with a CMO (chief marketing officer) is no longer "when will we have the analysis?" In his words, it has become "the analysis is here, what do we want to do?" Guffanti was speaking about accounts on JAKALA's hybrid agent model, which combines Claude-based agents with human review, approval and execution. On those accounts the campaign-optimization cycle fell from 5 to 7 working days to under 24 hours.